Reading eval results from disk and producing the HTML report are separate jobs in the hillclimb tooling for Claude Platform. Knowledge of how a particular run directory is arranged belongs on the reading side, while the other side outputs `report.html`. The component that reads is called the adapter and the one that outputs is called the renderer. Their only point of contact is a JSON file named `state.json`, which follows the hillclimb state schema v2.